**Answering a background session without opening it**

A Claude Code background session is waiting on a question, and you want to answer while staying on the list of sessions. In agent view (research preview), move to its row using the arrow keys and hit `Space`. You see the pending question, or the latest output if there is no question, without the whole transcript. Write your answer, press `Enter`, and it's sent while you remain in agent view. The panel that `Space` opened is the peek panel.